The `AWS authentication failed` message in Claude Code gives two pieces of advice at once: refresh your credentials, and if they are current, check AWS permissions and model access. It does so because Amazon Bedrock uses a 403 both for an expired security token and for an authorization denial, such as an `AccessDeniedException` caused by a missing IAM permission. Claude Code has no way to distinguish those causes, and a refresh cures only the expired token, so the message covers both.